`managedProjects`, added for third-party (3P) deployments in Claude Desktop v20.10192.0 (2026-12-29), defined ready-made projects with instructions for Claude. Each user got a copy of such a project. When an administrator changed the project later, the change reached only the copies that users hadn't changed themselves, so an edited copy did not pick it up.